An incident ID such as "INC-2023-Q4-011" may be written several times in the relevant sections of a document, and a retrieval-augmented generation (RAG) pipeline may still bring back unrelated ones. The returned text looks similar in meaning to the query, yet it lacks the specific information requested. The Claude Academy course "Claude with Amazon Bedrock" attributes this behavior to semantic search, which ranks by meaning and not by exact text, so repeated occurrences of an identifier don't guarantee that the right sections come back.